**`claude mcp add` and `/mcp` (Claude Code)**

`claude mcp add` is the shell command that adds an MCP server to Claude Code. MCP is how Claude Code connects to external systems that don't have a CLI. This example adds a server named `notion` over the HTTP transport:

```bash
claude mcp add --transport http notion https://mcp.notion.com/mcp
```

To see the server afterwards, start a new session in the project where it was added and run `/mcp`.